During code review for a children's growth-tracking app, an engineer flags what looks like a typo. One system prompt says "age and weight" and another says "age or weight" in nearly the same sentence. The app calls Claude Sonnet 5.6 on one screen and Claude Haiku 5.5 on another.

Both wordings are correct. Each prompt holds a medication dosing block, the `<medical_guidance>` text that has Claude report a child's dose from the product label. The versions for Claude Sonnet 5.6 and the nine-model group (Claude Opus 5.5, Claude Sonnet 5 and others) have Claude share what the label states for the child's "age and weight." Those for Claude Haiku 5.5, Claude Sonnet 4.6 and Claude Haiku 4.5 say "age or weight."

Every version reports the dose plus any instruction to ask a doctor. Leave the difference in place, since each block is copied exactly as written.